The person who runs a protein production facility receives a batch of designs with a note that the computer analysis raised no concerns. She asks whether she can skip testing if they dissolve, clump or get chewed up by enzymes.

She cannot, going by the honest-limits language in binder-gauntlet, the miniprotein binder design skill in Anthropic's `life-sciences` repository. Its file `references/honest-limits.md` says: "Solubility, expression, aggregation, stability and protease resistance are measured properties; the descriptors here flag risks and cannot clear them."

A descriptor here is a value computed for a design. The relationship runs in one direction. A descriptor may point to a risk in any of those five properties, but a design without flags has not been shown to be soluble, well expressed, free of aggregation, stable or resistant to proteases. Those answers come from measurement.